# Decision Guide: Matching a Zoom Video SDK for Windows Error to Its Fix

The video-sdk skill of the Zoom plugin, found at `partner-built/zoom-plugin` in Anthropic's knowledge-work-plugins GitHub repository, includes a Build Errors Guide that pairs common Zoom Video SDK for Windows build errors with causes and fixes. Find the message below and apply the matching change.

**If you see `error C2039: 'uint32_t': is not a member of 'std'`,** the SDK headers are relying on `uint32_t` without including `<cstdint>`. Place that include between `<windows.h>` and the SDK headers:

```cpp
#include <windows.h>
#include <cstdint>      // Add this!
#include "zoom_video_sdk_api.h"
```

**If you see `error C2027: use of undefined type 'ZOOMVIDEOSDK_NAMESPACE::IZoomVideoSDK'`,** an include or a namespace is absent. Add `#include "zoom_video_sdk_interface.h"`, then write either `using namespace ZOOMVIDEOSDK_NAMESPACE;` or `USING_ZOOM_VIDEO_SDK_NAMESPACE`.

**If you see `error C2259: 'MyDelegate': cannot instantiate abstract class`,** your delegate class, the one derived from `IZoomVideoSDKDelegate`, leaves some pure virtual methods unimplemented. All 80+ methods need an implementation. A method you do not use still needs an empty body, such as `void onSessionLeave() override {}`.

**If you see `error LNK2019: unresolved external symbol "CreateZoomVideoSDKObj"`,** the SDK library has not been linked. Two Visual Studio settings need entries: `$(SolutionDir)SDK\lib` goes in Additional Library Directories, and `sdk.lib` goes in Additional Dependencies.

**If you see "The code execution cannot proceed because sdk.dll was not found.",** the output directory lacks the SDK's DLLs. You can copy every DLL from `SDK\bin\` to the output directory by hand, or add a Post-Build Event that does the copying:

```cmd
xcopy /Y /D "$(SolutionDir)SDK\bin\*.*" "$(OutDir)"
```